**Q: We're stuck mid-term in a bad AI vendor agreement and they won't reopen it. Does the claude-for-legal review have anything useful to say, or do we just wait it out?**

The `vendor-ai-review` skill in Anthropic's claude-for-legal repository treats renewals as leverage points, so it has Claude prepare for the renewal. If the current agreement is unfavorable and the vendor won't renegotiate mid-term, the skill says to document the gaps now and flag them for the renewal. It also supplies the message for procurement: "This renewal should not close without AI addendum addressing [list]." The `[list]` placeholder holds the gaps that the review documented, and the AI addendum is the contract document covering AI-specific terms that should address them.